**Setting up custom security scan instructions in the Claude Code Security Reviewer Action**

The Claude Code Security Reviewer GitHub Action takes custom security scan instructions in two steps. First, create a text file that contains the custom security categories, for example `.github/custom-security-categories.txt`. Second, reference that file in the workflow step that uses `anthropics/claude-code-security-review@main`, setting `custom-security-scan-instructions` under `with:` to the file's path.

```yaml
- uses: anthropics/claude-code-security-review@main
  with:
    custom-security-scan-instructions: .github/custom-security-categories.txt
```